**How to add a slash command and an MCP server to a Claude Code plugin**

These steps follow the templates in the README of example-plugin, part of Anthropic's claude-plugins-official repository.

1. Choose the layout for the command. Two are loaded identically, `skills/<name>/SKILL.md` and the legacy `commands/*.md`, and they differ only in how the files are arranged. For a new plugin, the README recommends the `skills/` form.

2. Create the `SKILL.md` file and begin it with YAML frontmatter. A user-invoked skill, which is the README's term for a slash command, has a `name`, a short `description` for `/help`, an `argument-hint` and an `allowed-tools` list:

```yaml
---
name: skill-name
description: Short description for /help
argument-hint: <arg1> [optional-arg]
allowed-tools: [Read, Glob, Grep]
---
```

3. Run the command as `/skill-name`. In example-plugin itself, the equivalent invocation is `/example-command [args]`.

4. To integrate an external tool, add a `.mcp.json` file. This file configures servers for the Model Context Protocol (MCP), with the server's name as the key and `type` and `url` as its fields:

```json
{
  "server-name": {
    "type": "http",
    "url": "https://mcp.example.com/api"
  }
}
```

The name and address shown are placeholders from the template.

5. Expect different activation for the two additions. The user runs the slash command explicitly, whereas in example-plugin the example MCP server activates based on task context, as does the example skill.

An author who wants to see the older command layout can read `commands/example-command.md`, which example-plugin keeps as a reference.